Amazon Bedrock governs data handling for Claude in Amazon Bedrock, the Messages API service on the `bedrock-mantle` endpoint. AWS describes the details in "Data protection in Amazon Bedrock". For monitoring, the service emits logs to CloudWatch and also to CloudTrail. Anthropic's recommendation is to retain activity logs on at least a 30-day rolling basis, which helps with understanding usage patterns and investigating potential issues.